The LFA MCP Server is the integration that the LSEG Financial Analytics Plugin connects to, and it provides access to LSEG financial data and analytics. Its coverage is divided into nine domains: Bond Pricing, FX Pricing, Curves, Swaps, Options, Volatility, Quantitative Analytics, Time Series and YieldBook. The complete tool reference for the plugin is in the file CONNECTORS.md.